**Q: Before I show this to my leadership team, what will a /comp-analysis report from Anthropic's HR plugin look like?**

The skill's output template has up to three parts. First is a Market Benchmarks table followed by a sources line. Second is a Band Analysis table, included only if data is provided, with one row per employee:

```markdown
### Band Analysis (if data provided)
| Employee | Current Base | Band Min | Band Mid | Band Max | Position |
|---|---|---|---|---|---|
| [Name] | $[X] | $[X] | $[X] | $[X] | [Below/At/Above] |
```

Each row shows current base, the band's minimum, midpoint and maximum, and a position of Below, At or Above. Last is a Recommendations section covering specific compensation recommendations, equity considerations and, if applicable, retention risks. The plugin lives in anthropics/knowledge-work-plugins.